The README of the Corporate Counsel Plugin (`corporate-legal`, in Anthropic's claude-for-legal repository) sets out the status of everything the plugin produces: "Every output is a draft for attorney review — cited, flagged, and gated — not a legal conclusion." It divides the labor between the plugin and the lawyer. The plugin reads the documents, applies the user's playbook, finds the issues and drafts the memo. A lawyer then reviews, verifies and decides.